**Questions to ask when one case of a proof resists**

Someone stuck on the difficult branch of a case split may be proving more than necessary, and a cleaner contradiction would need less machinery. It is also worth trying another pair (a,b) in the equation that governs the function f, and working out what the branch's hypothesis says about f at inputs other than the one under study. These three checks for a stuck case appear in step 5b of the math-olympiad skill, which Anthropic publishes in its claude-plugins-official repository.